Mutating a nested object that a browser driver receives would also alter the conversation's message history, since the two share the same values. In `browser_toolset_20260801`, the beta browser toolset of the Anthropic TypeScript SDK, this applies to fields such as `input.target`, so the driver substitutes a new value instead of modifying the existing one. The model's keys also come through unchanged. Any code that deep-merges `input` into some other object has to leave out three of them: `prototype`, `constructor` and `__proto__`.